**My server is already in `claude_desktop_config.json`, so it gets MCP tasks in the desktop app like any other server, right?**

No. An MCP server configured in `claude_desktop_config.json` doesn't get MCP tasks, the long jobs (exports, builds) that a server runs itself while Claude Code follows their status. Add that server to the Claude Code CLI first, then run the tool from a terminal session. Terminal CLI sessions have MCP tasks on Claude Code v2.1.304 or later; if feature-flag fetching is off, you need an interactive terminal session on v2.1.317 or later. The server must also support tasks and be connected on protocol revision 2026-07-28, and it chooses call by call whether to start one.